A Claude API key turned up in a build log at a bicycle-repair booking site after a debug step printed every environment variable. The developer revoked it, made a new one, and now wonders how to stop keeping a long-lived secret in the pipeline at all.

Workload Identity Federation (WIF) is built for this. The workload authenticates to the Claude API with a short-lived OpenID Connect (OIDC) token issued by an identity provider the organization already operates: AWS IAM, Google Cloud, or any standards-compliant OIDC issuer. With WIF there is no static secret to mint, store in CI, rotate, or leak.

Federation is only as strong as the identity provider that signs the token. The developer should pair it with the controls that provider supports, such as workload identity binding, conditional access and audit logging.